**Two Routes from Clinical Knowledge to Software at Carta Healthcare**

Carta Healthcare builds Lighthouse, a platform that uses Claude to extract data from patient records for clinical registries, which collect standardized data on patients who share a diagnosis, procedure, or condition. The specialists who do this work by reading charts are called clinical abstractors. Hannah Glaser, the company's Applied AI Applications Manager, contrasted two ways of getting their knowledge into the product, in remarks published by Anthropic on April 8, 2026.

Both routes begin with the same material. Glaser said abstractors regularly give the team long explanations of how a specific data point works in practice. The routes differ in what happens next.

| | Translating into models and code | Writing into prompts |
|---|---|---|
| What happens to the explanation | It is translated into data science models and custom code | It is used directly in the prompts |
| Effort for that step | Weeks, by Glaser's account | The translation step is skipped |
| Delivery per registry | Months of engineering and QA | One week |

Glaser stated the per-registry change this way: "What used to take months of engineering and QA per registry now ships in a week." QA here refers to quality assurance. The timings are Glaser's description of her own company's experience.

The prompt route keeps abstractors involved in the result. For every data point that Lighthouse extracts, they see the supporting evidence and Claude's rationale, so they can validate findings and apply clinical judgment. One Carta Healthcare abstractor summarized the working relationship in two sentences: "Lighthouse doesn't replace my judgment. It enhances it."